**Interactive sign-in credential kind in Claude Desktop on 3P**

**Interactive sign-in** is the **Credential kind** that turns on in-app Google sign-in, where users click **Sign in with Google Cloud** in Claude Desktop on 3P and finish in their browser. With Claude Models on Google Cloud (Anthropic managed), the Claude API operated by Anthropic and billed through Google Cloud, fill in **Google OAuth client ID** and **Google OAuth client secret** from the OAuth client created in your Google Cloud project. Leave **Google OAuth scopes** empty. Each device needs Claude Desktop 19.28495.1 or later for this method.